**Q: My understanding is that Claude, running the QuickDesign skill, won't choose Seedance i2v on its own and has to either go with R2V or ask me first. Correct?**

That's right. The QuickDesign skill's card for `seedance-2.0-i2v` (Seedance 2.0 Image-to-Video) says "Don't pick this model autonomously." When Claude is considering it, the skill gives two routes: default to `seedance-2.0-r2v`, the reference-to-video model, or put the choice to you through `AskUserQuestion` so that you explicitly pick i2v. The card points to cardinal rule #0 in the skill's `SKILL.md` file for this guidance.